"Ship Code Faster with Claude Code on Vertex AI" is a technical webinar that Anthropic offers on demand on its claude.com site. It walks through the capabilities of Claude Code and explains how to set it up on Vertex AI, the Google Cloud platform. Live demonstrations show Claude Code handling real coding tasks end to end. The featured speakers are Ivan Nardini, Developer Relations Engineer (AI/ML) at Google Cloud, and Roy Arsan of Applied AI at Anthropic.